Anthropic's Enterprise Frontier Safeguards (EFS) guide has a page for setup on Amazon Bedrock that points readers to AWS, while the guide's other pages describe the Claude Console. That focus limits their use for Bedrock customers, who set up the EFS beta through AWS. For storage, keys, and Safety Cases, an organization on Bedrock should follow AWS's setup guide at https://docs.aws.amazon.com/bedrock/latest/userguide/anthropic-efs-enterprise-data-controls.html.